A finance graduate student has one free afternoon to try agent-written research on insider filings, and he wants every install and account item ready first. The Archil EDGAR demo in anthropics/claude-quickstarts, which runs analyst agents over SEC filings in Archil sandboxes, has two short lists of prerequisites.

His machine needs Python 3.10+ with the Archil SDK, `jq`, and the `ant` CLI 2.0 or later, logged in:

```sh
pip install -r requirements.txt
brew install anthropics/tap/ant
ant auth login
```

From the Archil console at console.archil.com he needs three things: a disk, identified by its `dsk-...` ID; an API key, from the API keys page; and a Disk Token, from the disk's own page. The API key and the Disk Token are separate credentials on separate pages, so he collects both.